**`(umask 077; set -C; cat > .env) <<EOF`**

`(umask 077; set -C; cat > .env) <<EOF` opens the command that writes the secrets file for the self-hosted Claude Managed Agents Compose stack. Compose reads that `.env` from the directory that holds `docker-compose.yml`.

```bash
(umask 077; set -C; cat > .env) <<EOF
CMA_PG_USER=cma_server
CMA_PG_PASSWORD=$(openssl rand -hex 32)
ANTHROPIC_API_KEY=sk-ant-...
CMA_SERVER__API_KEY=$(openssl rand -hex 32)
CMA_STORE__CREDENTIALS_ENCRYPTION_KEY=$(openssl rand -base64 32)
EOF
```

Run it only when no `.env` exists yet, then replace `sk-ant-...` with your Claude API key. A file left from an earlier run stays as it is.